**Finding and connecting MCP servers while customizing a plugin**

Customizing a plugin can involve locating an MCP server and getting it connected. Two tools cover these needs: one looks up connectors in the MCP directory (`search_mcp_registry`) and the other shows the user Connect buttons (`suggest_connectors`). Anthropic documents both in the GitHub repository anthropics/knowledge-work-plugins, inside the cowork-plugin-management plugin, where the cowork-plugin-customizer skill keeps a reference file on the topic named `mcp-servers.md`.